Representational rights at investigatory interviews may apply, and may change how the interview protocol runs, when a union or a collective bargaining agreement covers someone in the matter. That person can be the respondent, the complainant or any anticipated witness. In such cases a flag for Weingarten research is raised during intake by the internal-investigation skill, part of the employment-legal plugin in Anthropic's claude-for-legal GitHub repository.